**Q: We're a small startup about to try AI agents for the first time. Where should we point them first?**

Anthropic's article "Building AI agents for startups", published November 3, 2025, suggests beginning in areas that meet two conditions: human oversight already exists, and imperfect automation won't create major problems. Choosing work like that lets the agents cut your workload right away while people on your team verify the results. The article's warning about the alternative is direct: start in the wrong place and you burn time and credibility. So for a first project, look for a process where someone is already checking the output and where an occasional mistake is tolerable.